**Q: Notifications from subscriptions/listen, over stdio. How do I tell which subscription each belongs to?**

A: Read the `io.modelcontextprotocol/subscriptionId` field in the notification's `_meta`. In the stdio transport of the Model Context Protocol (MCP), specification version 2026-07-28, clients MUST use that field to correlate notifications delivered for an active `subscriptions/listen` request. The channel itself can't tell you, because all server messages share the single `stdout` stream and no request has a stream of its own. This differs from ordinary responses to client requests, which are correlated by their JSON-RPC `id`.